# Which security topics apply to your MCP project

Security guidance for the Model Context Protocol (MCP) names several attacks, and the ones that matter most depend on what you are building.

A server that calls other APIs faces the issue known as Token Passthrough. The rule is that the server must obtain a separate token for each API it calls. A server that proxies OAuth while using a single static client ID faces the Confused Deputy Problem, and it must collect the user's consent for each MCP client. If a server's tools return state handles, State Handle Hijacking is the topic to study. Builders of MCP clients have a different list: Mix-Up Attacks, OAuth Authorization URL Validation, and Server-Side Request Forgery.

Other mistakes can occur in any protected server. One is trusting a token merely because its signature is good. The same authorization server may issue tokens for many services, so an MCP server always validates the audience, the claim that states whom the token is for. The comparison is exact, against either the server's URL or an identifier that the authorization server reserves for this one server. A shared value such as `api` is not acceptable.

The authorization server's configuration deserves attention too. With Dynamic Client Registration (DCR) supported and the `registration_endpoint` left open, anybody can register a client. Deployments whose clients don't rely on DCR should disable it, and the rest should restrict registration, for example with trusted hosts and rate limits.